`settingSources`, the Claude Agent SDK option for choosing filesystem settings (`setting_sources` in Python), can be left out of a `query()` call. Omitting it is equivalent to passing `["user", "project", "local"]`. In that case `query()` reads the same filesystem settings as the Claude Code CLI: user, project, and local settings, CLAUDE.md files, and the skills, agents, and commands under `.claude/`. These two Python option objects therefore load the same sources:

```python
from claude_agent_sdk import ClaudeAgentOptions

omitted = ClaudeAgentOptions()
explicit = ClaudeAgentOptions(setting_sources=["user", "project", "local"])
```